**Command persistence in the Zoom Video SDK**

Commands on the Zoom Video SDK command channel, the custom messages that participants in one session send each other, are not persisted. The Linux guide in the partner-built Zoom plugin, found in Anthropic's knowledge-work-plugins repository, states the consequence directly: "late joiners won't receive previous commands." A participant who enters the session after a command was sent therefore does not get that command.